**A primary thread that spawns agents from a roster**

In one multiagent topology of Claude Managed Agents (created with the beta call `POST /v1/agents` and the `managed-agents-2026-04-01` header value), a session's primary thread directs the work and starts further session threads, choosing their agents from a list of at least 1 and at most 20 entries. Three of the ways to write an entry are a plain agent ID, a `{"type":"agent","id","version"}` reference, and `{"type":"self"}` so that the agent can invoke itself recursively. The list is `agents`, and the topology is `"type": "coordinator"` under `multiagent`, although `multiagent_20261001` is the recommended type.

```json
{"multiagent": {"type": "coordinator", "agents": ["<agent-id>", {"type": "self"}]}}
```